**Q: Checking my notes: the browser-use-demo's `find` action was switched to `claude-sonnet-5-5`. Is that accurate, and what prompted it?**

Your notes are accurate. On 9/29/26, the model used by the `find` action in `browser_use_demo/tools/browser.py`, part of the anthropics/claude-quickstarts repository, was moved from `claude-3-5-sonnet-20241022` to `claude-sonnet-5-5`. The older model is retired and returns 404. That 404 error had been swallowed, in the same way as a `TypeError` fixed that day. The `TypeError` came from passing `temperature` to `messages.create()`, which the `anthropic` SDK 1.0 and later no longer accepts, and it had made `find` always fall back to plain text search.